`CU_ENABLE_COMPUTER_USE_TOOLS=false` is the setting that the `first-run` skill places before the run command for its safe first task in the computer-use-best-practices demo, part of Anthropic's claude-quickstarts repository:

```bash
CU_ENABLE_COMPUTER_USE_TOOLS=false python -m computer_use \
  "Navigate to https://en.wikipedia.org/wiki/Special:Random three times, \
   take a screenshot each time, then summarize what you saw."
```

This task uses only the headless browser tool, so nothing on the user's screen moves. The model is asked to load Wikipedia's random-page address three times, capture a screenshot on each visit, and summarize what it saw.